**Q: Our Claude Team org doesn't restrict desktop extensions. Do I, as owner, need to add 10x Genomics to the team anyway?**

No. When the Desktop Extension Allowlist is toggled off in a Claude Team or Enterprise organization, all users can already access the Desktop Extension directory and install the 10x Genomics extension on their own. To confirm the setting, open Admin settings > Connectors, click the "Desktop" tab at the top, and check that "Allowlist" is off. Each user then opens the Claude Desktop App, goes to Settings > Extensions, clicks "Browse extensions", selects "10x Genomics", clicks "Install", and authenticates with a 10x Cloud Analysis account.